Wiping Canopy and getting everything back is a round trip that its specification tests. Clear All Data, protected by a confirmation, returns the app to a fresh state, and the Import function restores what was exported earlier. A complete backup comes from "Export All Data" under Settings > Data Management, while a single project downloads as a JSON file through "Export Project Data" in Project Settings. The export and import scenario of Canopy's `BUILD_PLAN.md`, in the archived repository anthropics/riv2025-long-horizon-coding-agent-demo, sets these requirements.